A script at an audiobook startup trims "Here's my analysis" from the top of Claude's competitor reports and reorders their sections before a newsletter tool imports them. It breaks whenever the wording shifts.

Showing Claude an example of the desired output targets the cause, because examples constrain format more effectively than abstract instructions. In Anthropic's market-intelligence example, the prompt showed one sample `<competitor>` block containing `<name>`, `<overview>`, `<swot>` and `<strategy>`, and asked for an analysis of AcmeGiant and AcmeDataCo.

Claude's reply consisted only of two `<competitor>` blocks, with no introductory text. Both used the sample's tags in the sample's order. Every SWOT category (`<strengths>`, `<weaknesses>`, `<opportunities>`, `<threats>`) held three bullets, where the sample had only the placeholder "- Bullet points".

The startup can give Claude such a sample block for its own rivals. If the newsletter tool needs JSON that follows a schema, structured outputs is the feature to use.